**Q: I have an Admin API key with `read:plugins`. If I set `organization_id` to our sister organization's ID, will I see its plugin?**

No, that request returns a 404. On Get Plugin (`GET /v1/organizations/plugins/{plugin_id}`) in the Claude Enterprise Plugins API, reading another organization through `organization_id` is reserved for one kind of key: a `read:org_audit` or `read:compliance_org_data` key that was created for all of a parent organization's linked organizations, which can read that parent's children. Every other key, including yours, may put only its own organization's ID in `organization_id`. Any other organization's ID yields a 404. If the sister organization is a child of the same parent, you need a key of that parent-wide kind to read it.